**Does `/init` only create `CLAUDE.md`?**

*I've always run `/init` in a new repo and gotten a `CLAUDE.md`. I assumed that's all it can do. Is there a more guided setup?*

There is. By itself, the Claude Code command `/init` initializes the project with a `CLAUDE.md` guide. Set `CLAUDE_CODE_NEW_INIT=1` and it becomes an interactive flow that also walks you through skills, hooks, and personal memory files.

```
CLAUDE_CODE_NEW_INIT=1
```

`/init` also notices some other tools. If it finds configuration for OpenAI Codex or Google Gemini CLI, it offers to carry that configuration over with `/import`, the command that brings instruction files, MCP servers, commands, subagents, and skills into Claude Code.